A `GIT_CONFIG_KEY_n`/`GIT_CONFIG_VALUE_n` pair exported in a Claude Code self-hosted runner's environment replaces the value that the runner fixes for the same git key in its `checkout` and `post-session` hooks (v2.1.280 or later; public beta on Team and Enterprise plans). Numbering starts at `0`, and `GIT_CONFIG_COUNT` states how many pairs exist:

```bash
export GIT_CONFIG_COUNT=1
export GIT_CONFIG_KEY_0=core.hooksPath
export GIT_CONFIG_VALUE_0='<hooks-dir>'
```

When the last pair that the count announces is absent, the runner ignores every pair you exported and logs a `[runner:warn]` line at startup.